Starting a co-browsing session from a customer's page requires a customer JWT, requested from the token server with `role: 1`, and a session object on which to call `start`:

```javascript
const { token } = await response.json();
sessionRef.start({ sdkToken: token });
```

Here `response` is the token server's reply and `sessionRef` holds the `session` object delivered during initialization. That object arrives, together with `success` and `error`, in the callback of `ZoomCobrowseSDK.init(settings, function({ success, session, error }) {...})`, the Zoom Cobrowse SDK call that the zoom-cobrowse-sdk skill's customer example makes first.